**A model for combining capability and triggers**

A skill's `description` can cover function and triggers in two parts. The first part names the capabilities, such as document creation, editing, and analysis with tracked changes, comments, formatting preservation, and text extraction. The second opens with "Use when Claude needs to work with professional documents (.docx files) for:" and numbers four cases: creating new documents, modifying or editing content, working with tracked changes, and adding comments, followed by any other document tasks. The skill-creator skill in `anthropics/financial-services` presents this pattern as its example for a `docx` skill.